An IT administrator named Tomás has been asked to let an internal question-answering assistant read company systems. So far, engineers have been copying wiki pages and README files into chats by hand. He wants to end the pasting, and he also wants to decide for himself what the assistant can reach.

In Claude Cowork, connectors let Claude work directly with a company's systems. Tomás adds one connector for each tool he wants Claude to use, and the permissions and access to those systems remain under his control. For an "Ask the Company" agent, which answers engineers' questions across internal systems, that means the Atlassian connector for Confluence, a GitHub connector for code, and optionally a Snowflake connector for the warehouse. Claude is more powerful when it works with these systems directly.